**Applying Intune policies to Claude on company and personal devices**

IT teams sometimes need an Intune app-protection policy to cover Claude on a mix of hardware: company-owned iPhones and iPads alongside employee-owned ones. They may also want Claude sign-ins to fall under Microsoft Entra Conditional Access. Both are supported by a managed iOS app that is separate from the standard Claude app and requires an Enterprise plan. That app is Claude for Intune.